`min_items: 3, max_items: 5`, written at the end of a field declaration, asks for an array of three to five elements in a Claude Ruby SDK model for structured outputs (Claude responses that match a JSON schema). Both keywords are arguments of `required` or `optional`. The typed array `Anthropic::ArrayOf[T]` holds only the element type and accepts neither keyword.

```ruby
class FamousNumber < Anthropic::BaseModel
  required :value, Float
end

class Output < Anthropic::BaseModel
  required :numbers, Anthropic::ArrayOf[FamousNumber], min_items: 3, max_items: 5
end
```